**C# and Ruby services, plain uploads and deletes. Which accessor?**

*Nothing fancy. I just don't want to pick the wrong entry point in the Claude SDKs.*

Use the stable namespace: `client.Files` in C# and `client.files` in Ruby. The Files API is out of beta and needs no beta header, so standard work such as uploading, listing and deleting belongs there. The spelling varies by language:

- Python, TypeScript, Ruby: `client.files`
- C#, Go: `client.Files`
- Java, Rust: `client.files()`
- PHP: `$client->files`

Each SDK also has a beta namespace, which is `client.Beta.Files` in C# and `client.beta.files` in Ruby. Switch to it for a Files feature that is in beta, and pass that feature's beta when you do.